Say your browser saves files somewhere that neither the bash tool nor `file_upload` nor any other tool in the environment can read. For the Claude API's browser use tool (`browser_toolset_20260801`), the completion report in `browser_state.state_changes` then names no location, and the file is identified solely by the `download_id` you assigned:

```json
{
  "type": "download_completed",
  "download_id": "dl-1",
  "url": "https://example.com/pricing/price-list.csv"
}
```

If a tool in the same environment can read the file, for instance at `/home/user/downloads/price-list.csv`, that location may be added. The field that holds it is the optional `path`.